Forward multiples, also called NTM (next twelve months) multiples, are described as the primary valuation reference for equity research, IB/M&A and corp dev readers, so Claude must never show only trailing multiples when the tools return forward ones as well. Transaction values get similar protection: a known deal value from the M&A tools can't be replaced with "Undisclosed," a word reserved for transactions where no value comes back. That guidance is given in the Data Integrity Rules of the tear-sheet skill in the S&P Global plugin, in Anthropic's anthropics/financial-services repository.